`PromptArgument` is the type in the Model Context Protocol (MCP) 2026-07-28 schema that describes an argument a prompt can accept. A prompt, in MCP terms, is a prompt or prompt template that a server offers. The interface has four fields, and `name` is the only one that is mandatory; `title`, `description` and `required` carry the optional marker.

```typescript
interface PromptArgument {
  name: string;
  title?: string;
  description?: string;
  required?: boolean;
}
```